**Answering custom tool calls while a server call is pending**

A response from the Claude Messages API can call your custom tools and leave a server tool or MCP connector call without a result. A single `user` message should answer all the `tool_use` blocks. A slow tool needn't finish first, because async tools let you mark its call as running. If an earlier async call has completed, its late result fits in that message too. This is the rule for `stop_reason` `tool_use`. A running first result looks like this:

```json
{ "type": "tool_result", "tool_use_id": "toolu_05", "status": "running", "content": "Build started" }
```